**Q: Half my freelancers get paid through PayPal and a couple through Stripe. I assume the small-business plugin treats those payments differently from ordinary ledger payments when it builds my 1099 list?**

Yes, it does. In its 1099 prep, the tax-season-organizer skill in Anthropic's small-business plugin has Claude pull all "Goods & Services" payments sent through PayPal and all transfers or payouts made to external parties through Stripe. The skill notes that PayPal issues its own 1099-K form to contractors above the threshold, and it applies the same caveat to Stripe. Claude therefore flags these payments separately in the output, and the accountant determines whether a 1099-NEC is also needed for each contractor.